Health Data Avatar (HDA), a Claude marketplace plugin for health history, lets users work directly with the transcriptions of their medical files. Its listing says that users can review and edit those transcriptions at any time and compare them with the original files. The same listing adds that users can continuously enrich their health history "so nothing gets lost."